**Q: When did the skills usage report show up in Claude Tag analytics?**

Anthropic's changelog announced it on October 26, 2026, in an entry titled "Claude Tag analytics show which skills get used." The feature is a new Skills view inside Claude Tag analytics, and it was labeled beta at that announcement. Its job is to show which of the skills attached in an organization's Slack channels actually get used, by reporting how often Claude runs each one. The entry lists Slack as the surface and Team and Enterprise as the account types.